**I mistyped my proxy hostname and Claude Code started anyway. Isn't it supposed to validate that at launch?**

Mostly it doesn't. In Claude Code, a wrong proxy address or a bad certificate path usually stays hidden until a later request fails with a connection or certificate error. A well-formed URL that points at the wrong host is that kind of mistake.

The exception is a proxy URL that Claude Code can't parse at all. If such a value comes from your shell or from `~/.claude/settings.json`, launch stops and the error names the variable you need to fix. (From v2.1.327, some non-terminal starts continue on an `HTTPS_PROXY` value lacking `http://`.) To catch the quieter mistakes before sending a request, start with `claude --debug` and read the log.